**Limiting Claude Code's agent view to one directory**

Agent view launched in Claude Code 2.1.139 as a Research Preview that listed every session, whether running, blocked on you or done. To narrow that list to a single directory, version 2.1.141 (May 13, 2026) supplied a flag that takes a path. The full form was `claude agents --cwd <path>`.